**The Zoom plugin for Claude has a bunch of skills and I can't tell which one fits my AI Companion project. How do they line up with what I'm trying to build?**

Match the skill to the job, as the plugin's AI Companion Integration guide in Anthropic's knowledge-work-plugins repository does. An AI agent that searches Zoom meeting context and invokes tools over it calls for `zoom-mcp`. Fetching a summary once a meeting is over uses `zoom-rest-api`. Pulling transcripts in a deterministic backend pipeline takes two skills together, `zoom-rest-api` and `zoom-webhooks`. Streaming a transcript in real time belongs to `rtms`, and controlling AI features inside an embedded meeting is handled by `zoom-meeting-sdk`.